**Sentry issue search endpoints**

Sentry's issue search has two entry points with one query grammar, according to the `sentry-api` skill reference in Anthropic's claude-tag-plugins repository:

```
GET /api/0/organizations/{org}/issues/
GET /api/0/projects/{org}/{project}/issues/
```

The first is org-wide and the second is project-scoped. Parameters are `query`; `sort` (`date`, `new`, `freq`, `user`, `trends`, `inbox` or `recommended`); `statsPeriod` (such as `24h` or `14d`) or, as an alternative, ISO-8601 `start` and `end`; repeatable `project` (numeric ID or slug) and `environment`; `cursor`; `limit`, at most 100; and `shortIdLookup=1`, which allows bare short IDs in `query`.